Ingrid has just inherited a customer-routing agent from a teammate who moved to another project. The only history she was handed is a spreadsheet with a few dated notes, and she doubts that it covers every prompt change.

The agent is on Managed Agents, which keeps its prompt server-side. `agents.create` returns version 1, and each later `agents.update` produces a new immutable version under the same agent ID. The Anthropic Python SDK can return all of them through its beta namespace:

```python
from anthropic import Anthropic

client = Anthropic()
versions = client.beta.agents.versions.list(AGENT_ID)
```

`AGENT_ID` is the ID of the inherited agent, and the call returns every version of it. Once Ingrid knows which versions exist, she can test any of them by pinning a session with `agent={"type": "agent", "id": AGENT_ID, "version": 1}`, substituting the number she wants.